**I installed a Claude Code plugin called `my-first-plugin` that has a skill named `hello`. So I just type `/hello` to run it, right?**

Not quite. A skill that comes from a plugin carries the plugin's name as a prefix, and that holds for every plugin skill in Claude Code. Start a session and enter:

```
/my-first-plugin:hello
```

The form is a slash, the plugin's name, a colon, and the skill's name. With this greeting plugin, Claude responds by greeting you. If you're unsure what a plugin's skills are called, run `claude plugin details my-first-plugin` in your shell. Its `Component inventory` shows `Skills (1)  hello`, and you add the plugin prefix when you invoke it.